After her network team added a proxy, Marta's Claude Code requests to Amazon Bedrock began failing with an error that names a content type. A colleague suggests silencing the error.

The failure comes from a check in Claude Code: a Bedrock streaming response should carry the content-type `application/vnd.amazon.eventstream`. If a different type arrives, the request fails and the error reports that type. It signals that a gateway or proxy is transforming the response.

A bypass exists in Claude Code v2.1.208 or later. Setting `CLAUDE_CODE_DISABLE_BEDROCK_CONTENT_TYPE_GUARD` to `1` skips the check:

```bash
export CLAUDE_CODE_DISABLE_BEDROCK_CONTENT_TYPE_GUARD=1
```

That is not the recommended fix, however. Marta should ask the network team to configure the proxy to forward both the `Content-Type` header and the body unmodified, and leave the variable unset.